**Q: We'd love our MCP client to get refresh tokens so users aren't signing in constantly. Should our MCP server advertise `offline_access` to make that happen?**

The 2026-07-28 revision of the Model Context Protocol (MCP) specification advised against that. Its refresh token guidance, from SEP-2207, says MCP servers SHOULD NOT include `offline_access` in the `WWW-Authenticate` scope or in their Protected Resource Metadata. The signal belongs on the client side: a client that wants refresh tokens SHOULD list `refresh_token` in its `grant_types` metadata. So leave `offline_access` out of those two server-side places and add `refresh_token` to the client's `grant_types`. Both points are SHOULD-level recommendations.